A bike-rental company runs a tool server for its fleet system, and the server requires a login. The developer wants an agent to use it but cannot tell whether the address and the credentials belong in one request or two.

MCP server integration in Claude Managed Agents (beta, header `anthropic-beta: managed-agents-2026-04-01`) takes two steps. An MCP server is an external tool server reached by URL, and a vault holds credentials. First, the agent declares the server in its `POST /v1/agents` body, which includes these fields:

```json
{
  "mcp_servers": [
    { "type": "url", "name": "my-tools", "url": "https://my-mcp-server.example.com/sse" }
  ],
  "tools": [{ "type": "mcp_toolset", "mcp_server_name": "my-tools" }]
}
```

Second, the session, which is a run of that agent, attaches a vault containing credentials for that server URL. The `POST /v1/sessions` body does this with `"vault_ids": ["vlt_abc123"]`.